The Daily Usage Report is one of the Zoom REST API reports covered by the Reports reference in the partner-built Zoom plugin for Claude (GitHub repository anthropics/knowledge-work-plugins). According to that reference, the report is retrieved with this request:

```bash
GET /report/daily
```

It lists two query parameters, `year` and `month`, and marks each of them as required, so a call has to supply both.